The coordinator of a youth football league needs a sign-up app before the season opens. She isn't sure whether to begin from nothing, adapt something that exists, or look through templates first, and she also has to get the finished app deployed.

The Lovable MCP Server, available as the Lovable connector in the Claude marketplace, includes project tools named for each of those steps:

```
list_projects
get_project
create_project
deploy_project
remix_project
list_template_projects
list_library_projects
```

For looking around, there are `list_projects` and `get_project`, along with `list_template_projects` for template projects and `list_library_projects` for library projects. For starting the work, she has `create_project` and `remix_project`. The last step, deployment, belongs to `deploy_project`. A project here means a Lovable app, and the server as a whole lets users create, iterate on, inspect, and deploy such projects.